Moving an agent's working model from Claude Sonnet 5 to Claude Sonnet 5.5 or Sonnet 5.6 invalidates certain Opus advisors. The advisor tool (beta, Claude API) checks the advisor against the executor, the model doing the task, and two Opus advisors stop at Sonnet 5. The same two are refused by Opus 5, Opus 5.5, Opus 5.6 and all listed Fable and Mythos executors. They are `claude-opus-4-7` and `claude-opus-4-8`. Claude Opus 4.7 and Claude Opus 4.8 remain valid advisors for Haiku 4.5, Haiku 5.5, Sonnet 4.6, Sonnet 5, Opus 4.6, Opus 4.7 and Opus 4.8 executors.